# Missing and invalid header values in Zoom OAuth

The Zoom plugin is a partner-built Claude plugin in the anthropics/knowledge-work-plugins GitHub repository, made for planning, building and debugging Zoom integrations. Its oauth skill contains a reference file, `oauth-errors.md`, that lists Zoom OAuth error codes with their messages, possible causes and recommended mitigations. The file cites Zoom's OAuth developer documentation (https://developers.zoom.us/docs/integrations/oauth/) as its origin. Several of its entries concern values that a request carries in its header.

Code 4700 appears in three forms. With the message "Token cannot be empty.", the token is missing, and the developer checks that it is present in the header with the correct value. With an empty message, the cause varies by API, so the developer uses the tracking ID to find more information in the logs and contacts Zoom. With an exception message, 4700 is a catch-all for unexpected errors, and the code should be reported to Zoom.

The app's credentials are its client ID and client secret. When they are absent from the header or the request parameter, Zoom returns 4706 with "Client ID or client secret is missing." The same code has a second message, "Missing grant type.", used when the header lacks the grant type that OAuth requires. Codes 4702 and 4704 ("Invalid client." / "Invalid client secret.") mean that the client ID does not match the authenticated client, that the ID or secret was entered incorrectly, or that the related app doesn't exist. The developer verifies both values in the header and contacts Zoom if they prove correct.

Code 4724 ("Exception error message.") concerns a JWT, a signed token. It means an invalid JWT was passed in the header, and the mitigation is to confirm that the JWT is correctly signed and that the header's token is valid.